Sending an event to a Managed Agents session has two sides: the request that leaves your application, and the work that the agent does inside the session. OpenTelemetry coverage follows that split. The session and the agent's activity belong to API tracing. The request carrying the event is traced in your application by the Anthropic SDK, through the feature called SDK tracing, which lists Managed Agents on the Claude API, Claude Platform on AWS, and Claude Models on Google Cloud (Anthropic managed).